**Q: Once `forceLoginOrgUUID` is set to our organization ID, every kind of Claude Code sign-in gets checked against it, doesn't it?**

No, its reach is narrower than that. The Claude Code setting `forceLoginOrgUUID` checks claude.ai sign-ins only. In the example `settings-hipaa.json`, you replace its placeholder with your organization ID, and until the ID matches, Claude Code exits at startup for every claude.ai sign-in. Claude Console sign-ins aren't covered by the check. For that reason, the HIPAA settings example README in the anthropics/claude-code repository lists Claude Console sign-ins among the things its files don't cover and advises not giving developers Claude Console access.